An old snippet in the team wiki at a pet-sitting marketplace fetches Claude token counts and spending from two paths: `/v1/organizations/usage_report/messages` and `/v1/organizations/cost_report`. One developer wants to know whether the weekly report that uses them is safe, and whether to copy the snippet for a new finance feed.

Those two endpoints form the Usage and Cost API. It is a legacy API, and it remains supported for Claude Console organizations, so the weekly report rests on a supported interface. The new feed should be built on the Usage and Cost Analytics API. That API is in beta, and it reports usage and cost with more grouping and filtering dimensions. When the team decides to move the weekly report as well, the guide "Migrate from the Usage and Cost API" covers moving an existing integration.